# Design note: a subscription table for an MCP client on stdio

**Context.** Our client speaks the Model Context Protocol (MCP), specification version 2026-07-28, over stdio. Two components need server notifications: a tool palette and a resource viewer. The protocol says that a client MAY hold several `subscriptions/listen` subscriptions at once, so each component opens its own notification stream, one for tools-list changes and one for resource updates.

**Routing.** On stdio, all messages travel over a single channel. We keep a table keyed by the JSON-RPC `id` of each `subscriptions/listen` request, because that `id` is the subscription's identity. Each notification on a stream repeats it in `_meta` under `io.modelcontextprotocol/subscriptionId`. Using this field for correlation is a MUST for stdio clients, so the dispatcher looks it up for every subscription notification.

**Ordering.** The server MUST send `notifications/subscriptions/acknowledged` before anything else on a subscription. That guarantee is per subscription ID and not per channel. If the palette's subscription has ID `1` and the viewer then opens one with ID `2`, notifications for `1` MAY arrive before the acknowledgment for `2`. The dispatcher therefore must not treat the next incoming message as the acknowledgment.

**Cancelling.** When a component closes, we send `notifications/cancelled` referencing the ID of its `subscriptions/listen` request and remove the table entry. Closing the SSE (Server-Sent Events) stream is the HTTP way to cancel, and it does not apply to our transport.

**Reconnecting.** The server retains no subscription state across stdio reconnections. After a terminated connection is re-established, the client MUST send `subscriptions/listen` again for each subscription that it wants back, so every table entry also stores the `notifications` filter that opened it.